Picture a request handler in a TypeScript service that opens an OpenTelemetry span and then calls Claude through the Anthropic SDK. The team wants the SDK's span shown inside the handler's span. Nesting of that kind is made possible by a globally installed context manager. The class for the job is `AsyncLocalStorageContextManager`, and its import path is `@opentelemetry/context-async-hooks`.

```typescript
import { AsyncLocalStorageContextManager } from "@opentelemetry/context-async-hooks";
import { context } from "@opentelemetry/api";

// Lets SDK spans nest under the handler's span.
context.setGlobalContextManager(new AsyncLocalStorageContextManager());
```